**Capping turns and reshaping messages in a Managed Agents client**

Suppose an application on Claude Managed Agents (beta) needs a ceiling on turns. It keeps its own tally client-side, which stands in for the Claude Agent SDK's `max_turns` setting (TypeScript: `maxTurns`). Message handling follows the same pattern. The client can process what the user typed ahead of sending it as `user.message`, and it can process the reply once `agent.message` arrives. Those two points in the event flow are where the Agent SDK's slash commands and output styles get reimplemented.